`issuer` and `jwks_uri` both point at `identity.anthropic.com` in the discovery document for signing in with Claude (beta):

| Field | Value |
| --- | --- |
| `issuer` | `https://identity.anthropic.com/users` |
| `jwks_uri` | `https://identity.anthropic.com/users/jwks.json` |

The issuer value includes the `/users` path. The second field gives the location of the signing keys, and an app should fetch the keys from it instead of hardcoding them.